Three partner labs have each produced single-cell data, and a project coordinator needs the same cell type names used in all three before a deadline. An expert-labeled atlas exists. He wonders whether borrowing its labels suits this job or whether each lab should annotate by hand.

His case fits reference mapping, which predicts cell types in unannotated data with a model trained on annotated reference data. The label transfer guide in the scvi-tools skill, from the bio-research plugin in Anthropic's knowledge-work-plugins repository, gives four grounds for using it. One is annotating a new dataset using an existing atlas. Another is consistent annotation across multiple studies. The third is speed, since there is no need to re-cluster and manually annotate. The last is quality, because the method draws on expert-curated reference annotations.